A backend developer is moving his service's model requests to a different Anthropic Workspace. A teammate mentions that some Workspaces expect each request to identify a particular profile, and he wants to check whether this one does.

The `user_profile_id` attribute of the `anthropic_workspace` data source, part of the Anthropic Terraform provider, answers the question. It is a read-only string with the ID of the user profile attached to the Workspace, or null if the Workspace has none.

```hcl
output "profile" {
  value = data.anthropic_workspace.target.user_profile_id
}
```

A non-null result affects his code, because every inference request through a Workspace that has a user profile must name that profile. The attribute gives him the ID that his requests have to name. A null result means no profile is attached.